A platform engineer at a logistics company scripts the setup that tells Anthropic where to send request traces. She is signed in, yet every attempt to create or remove the export target fails. Her shell profile also exports the key that the company's shipment-tracking app uses.

On the Claude API, these export targets are OpenTelemetry *destinations*: each one holds an observability platform's OTLP endpoint and its authentication. When a request to add, change, or delete a destination fails, the environment variable `ANTHROPIC_API_KEY` is the thing to check. If it is set, the Claude SDK and the CLI send that key in place of her sign-in or token.

The fix is to leave the variable unset in the shell that manages destinations, then run the request again:

```bash
unset ANTHROPIC_API_KEY
```

Adding and changing destinations also takes the admin role in the Claude Console organization.